To turn a report, a set of notes, or an earlier conversation with Claude into a slide deck that matches the company brand, use Claude Slides, not Claude Design. The resulting presentation can be exported in two formats, PowerPoint and PDF. An admin looking to control this presentation tool should open Organization settings > Artifacts, where it has a setting of its own.